**Q: Doesn't a person have to review every request for a higher spend limit in Claude Enterprise?**

No, a scheduled job can handle them through the Spend Limits API. It works in three steps. First, list what's pending, shown here in Python:

```python
client = anthropic.Anthropic()

increase_requests = client.beta.organization.spend_limits.increase_requests.list(
    status=["pending"], limit=100
)
```

Second, apply your organization's approval policy. Third, approve or deny each request.

The policy is yours to define, and people can stay involved where it matters. One option is to auto-approve members whose current `amount` is below a threshold and route larger caps to manual review. The Enterprise Admin API key needs `read:spend_limits` to list requests and `write:spend_limits` to approve or deny them.